**Choosing between on-demand reference and a centrally owned bundle**

If the goal in Claude Code is for reference material to enter context only when a task calls for it, write it as a skill. If the goal is central ownership by a platform team, with versioning and installation for all developers via managed settings, build a plugin. The second option can contain the first, since plugins bundle skills together with hooks and commands.